Comparing the last 30 days of website traffic with the 30 days before, channel by channel and measured in sessions, users, engaged sessions and key events, is what `/traffic-report` does. Listing top queries and pages, movers, and pages that have high impressions but a low click-through rate (CTR) from Google Search Console is the work of `/seo-report`. These commands are included in Windsor.ai for Web Analytics, a Claude marketplace plugin.